# Sharing a plugin with clients through a link

Nadia is an independent consultant who built a Claude plugin for her clients' marketing teams. They belong to different companies, and she doesn't want a public listing. Until now she has sent folders by email.

Her own marketplace solves this. A plugin marketplace is a Git repository with a `marketplace.json` file that lists plugins. Nadia adds her plugin to that file and gives clients the repository URL.

Anyone who has the URL can add the marketplace in one of two places: on claude.ai, from **Add > Add marketplace** on their plugins page (https://claude.ai/customize/plugins/yours), or from the Claude Code command line. Clients who work in the browser and clients who work in a terminal both install from the same repository.